**Testing with a plain HTTP client, but I only have a CLI sign-in**

*Our team tools run through Anthropic's `ant` CLI, so the only thing I ever set up was `ant auth login`. Today I want to send a raw request to the Claude API from a small HTTP client to check a response body. Do I have to go and create an API key first?*

No separate key is needed for that. The credentials from `ant auth login` can be reused when you call the Claude API with `curl` or with another HTTP client. Get the access token with `ant auth print-credentials --access-token` and send it as a bearer token in the `Authorization` header. If the request will run in CI, use Workload Identity Federation instead.